**Organization settings: retention and the Compliance API in Claude Enterprise**

Organization settings is where a Claude Enterprise organization sets both retention, the organization-wide window for keeping conversation content, and the Compliance API, the record of activity feed events, chat data and file content. The Primary Owner is the role that turns the Compliance API on. Both are best configured before members get access, since the stretch before recording starts has no content record behind it.